`plan.md`, the committed plan from Claude Code plan mode, is meant to stay current while the work is implemented. Claude Academy's AI-native SDLC playbook says that when the implementation departs from the plan, `plan.md` is updated in the same commit. The playbook also suggests considering a hook to enforce synchronization between the plan and the implementation.